`ant auth status` is the Claude Platform `ant` CLI command that prints the current authentication state. It shows the credential source that the CLI selected (API key environment variable, OAuth sign-in, federation, Google Cloud, or profile), the active profile, the workspace to which the active token is scoped, and the configuration directory paths. Rows marked `(active)` identify the credential source and workspace that won.

```text
Active profile:  default
Config dir:      ~/.config/anthropic
Profile config:  ~/.config/anthropic/configs/default.json
Credentials:     ~/.config/anthropic/credentials/default.json

Credentials
  (active) * Profile (user_oauth) [via active_config]       sk-ant-oat01-EXA...
...

Workspace
  (active) * Workspace                                      wrkspc_01... (Engineering)
```